**Orchestration mode example, Python: where does effort go, and is it beta?**

It goes at the top level of each request, and setting it there needs no beta header. Anthropic's example for the Claude API, which builds a session-level mode where the model fans work out to parallel subagents, defines the value once as a constant beside the model name:

```python
MODEL = "claude-opus-5-6"
EFFORT = "xhigh"
```

Every request then carries that effort value at its top level. `xhigh` is one of the documented effort values, not a special tier. Turning the mode on and off is handled separately, through mid-conversation system messages, and those work only on the models and platforms that support them.